The patch review brief of the Claude Security plugin for Claude Code (`patch-review-brief.md`) gives the reviewer of a proposed fix a single question. In the brief's words: "what can an attacker do with this change in place that they should not be able to — a path the change opens, or the finding's own exploit still reachable by another route?" The finding is the vulnerability that the patch is meant to fix. The question therefore has two parts: a new path created by the change, and the original exploit surviving through a different route.